Luis, an IT administrator at a subsidiary of a media company, tries to read a flagged Claude message. The call fails with a 400, and `error.details.error_code` reads `api_key_not_restricted_to_organization`. His own organization has the Compliance API on, so the failure puzzles him.

For Get Review Item (`GET /v1/compliance/review/items/{item_id}`, a beta Compliance API endpoint in the Claude API), this code points at the key's reach. It means the API key covers all organizations under a parent, and that parent has the Compliance API turned off.

The remedy is a new key. Luis creates it in the organization where his current key was created, which has the Compliance API on. If the option "Only this organization" appears during creation, he chooses it. He then repeats the request with the new key.